Finding the session that a scheduled Claude Managed Agents run produced takes one fetch of the deployment run. The field is `SessionID` in the Go and C# SDKs, `sessionID` in PHP, `sessionId` in Java and otherwise `session_id`. Subscribing to session events is the other way to follow the work. The beta webhook confirming that the session was created is `deployment_run.succeeded`; if none was created, `deployment_run.failed` arrives instead, and the fetched run holds the error details.